Nudging an agent while its Claude Managed Agents (beta) session waits on the client normally fails. At `stop_reason: requires_action` the rule is settle events only, so a `user.message` meant to steer the current outcome, the goal being graded against a rubric, is rejected with a 400. There is a case where that message is usually let in at `requires_action` anyway: when the session uses async tools.